Running the fingerprint command against the wrong install, or skipping one, leaves a gap in the list of expected certificate authorities (CAs) for a Claude Enterprise MCP tunnel. So the engineer works install by install, giving each Helm install's name and cluster context and using each Docker Compose install's deployment directory. Stopped installs and neighbors on a shared cluster or host are covered too, while an added host has the same CA as its first host. This opening step of the tunnel check is "List the CAs in use."